An agency built a meeting-notes bot and is handing it to the client, who will run it under their own organization. As proof of quality, the handover document cites a season of traffic without one rejected request. The bot, however, trims old transcript turns as meetings run long.

A clean record proves little here. Preserved thinking on the Claude API has a prefix check, which compares the conversation before a replayed `thinking` block with what it was when the block was made. One result promises nothing about later requests, and that includes requests moved to a new organization or cloud account. Code whose edits went unnoticed can start returning 400s.

Before handover, the agency has two remedies: stop editing turns already sent, or set `prefix_mismatch_behavior` explicitly to `"error"` or `"drop_block"`. The `"drop_block"` value needs `adaptive` thinking.